**Why a non-interactive Claude Code run denies tool calls**

When a script runs `claude -p` or the Agent SDK and Claude's tool calls come back denied, check whether a permission mode was set. From Claude Code v2.1.302 onward, leaving it unset means any call that requires approval gets refused, unless `--permission-prompt-tool`, a `canUseTool` callback, a hook, or an allow rule grants that approval. The mode responsible is Manual mode. In settings and in SDK options it goes by its config value, `default`.